A wedding-planning service wants Claude to check open dates on a venue group's hosted calendar tools. The venue group only serves signed-in partners, and the developer has finished its OAuth sign-in and holds a token. She cannot see where in a Claude request it belongs.

The MCP connector, in beta on the Messages API, connects to remote Model Context Protocol (MCP) servers and supports OAuth Bearer tokens for servers that require authentication. The token goes in the `authorization_token` string of that server's own entry in `mcp_servers`:

```json
{
  "type": "url",
  "url": "https://venues.example.com/sse",
  "name": "venue-calendar",
  "authorization_token": "YOUR_TOKEN"
}
```

She replaces `YOUR_TOKEN` with the token she obtained. The field is optional, so an entry for a server that needs no authentication leaves it out. The request also needs `{"type": "mcp_toolset", "mcp_server_name": "venue-calendar"}` in `tools`.